**Context editing on Claude Opus 5.6: no warning before clearing**

Context editing is a beta feature that can clear old tool results from a conversation. Claude Opus 5.5 gets a warning before the results are cleared. Claude Opus 5.6 doesn't get one. When moving an agent to Claude Opus 5.6, check that it saves the results it needs in time, since the missing warning changes behavior even when the API returns no error.